# The Zoom Layers API and Its Four Modes

The Layers API is the part of the Zoom Apps SDK that builds immersive video layouts and camera overlays. The partner-built Zoom plugin in the anthropics/knowledge-work-plugins repository documents version 1.5 in the Layers API reference of its zoom-apps-sdk skill. The API requires Zoom Client v5.10.6 or later, and an app that uses it is categorized as an "Immersive App" on the Marketplace.

Four modes make up the API. Team mode places participants on a canvas with their backgrounds removed, which suits a podcast, talk show or classroom. Presentation mode also uses a canvas but shows full-width participant video tiles, for presentations and branded meetings. Camera mode overlays the user's own camera feed using off-screen rendering (OSR), for branding, name tags and effects. The Controller is a sidebar app that coordinates the Layers modes, and each of the other three requires it.

An app enters Team, Presentation or Camera mode by calling `zoomSdk.runRenderingContext(options)`. Its `view` option is required and is either `"immersive"` or `"camera"`. The optional `defaultCutout` sets the default cutout shape, meaning how each participant's video is cropped, for every `drawParticipant()` call in that context. Team and Presentation share the immersive view and differ in this default:

```javascript
// Team mode (person cutout — removes backgrounds)
await zoomSdk.runRenderingContext({
  view: 'immersive',
  defaultCutout: 'person'
});

// Presentation mode (rectangle cutout — keeps backgrounds)
await zoomSdk.runRenderingContext({
  view: 'immersive',
  defaultCutout: 'rectangle'
});

// Camera mode (affects only your video stream)
await zoomSdk.runRenderingContext({ view: 'camera' });
```